"Amount due" on a Claude Team plan invoice is the invoice total minus any applied balance, where applied balance means a credit already on the organization's account that was used toward the invoice. The resulting figure is what the organization's payment method was charged. This reading holds for Team plans purchased directly on the web.